**`thinking: {"type": "adaptive"}` as a precondition on two models**

`thinking: {"type": "adaptive"}` is the only thinking setting under which Claude Sonnet 5.5 and Claude Haiku 5.5 support `prefix_mismatch_behavior: "drop_block"`, the option that has the Claude API discard mismatched thinking blocks (it needs the `thinking-binding-controls-2026-08-01` beta header). This matters after threshold compaction, the beta feature that summarizes older context at a token threshold, when recent turns are put back behind the summary. With a different thinking setting on either model, the application cannot count on the API and has to remove the old `thinking` and `redacted_thinking` blocks in its own code.